Gwen owns a plumbing business, and one employee's hourly figure in the records is higher than it was last time. She may have approved the increase herself, or someone may have mistyped it.

Under the payroll-prep skill in Anthropic's Small Business plugin, Claude is not to accept a changed pay rate silently. It is told to show the new rate, the previous rate and the dollar difference, then ask which explanation is right. The skill's example:

```
Luis reads USD 32.00 this period, USD 29.50 last. That is USD 100 a week.
Raise, or a bad entry?
```

The skill reasons that raises and data errors are both common, and that pay corrections are miserable to unwind. Reading USD 32.00 from the record, using it and mentioning nothing is the behavior it marks as bad.